**Custom role creation comes first in Claude Enterprise setup**

Custom roles, the admin-defined sets of capabilities and permissions on a Claude Enterprise plan, should be created early when setting up role-based permissions. They are built under Organization settings > Roles before any features are enabled and before members are migrated to the "Custom" role. Following this order means the roles already exist and are ready to enforce access at the moment the features turn on.